On Claude Platform on AWS, `anthropic-workspace-id` is the request header that carries the ID of the workspace being targeted. Inference and resource requests must include it, and that group covers calls to the Messages API, the Models API, the Files API and the Claude Managed Agents endpoints. The Admin API is the exception, since its requests don't require the header. The SDK client for Claude Platform on AWS, which is in beta, handles this header for you.